Output-tokens-per-second (OTPS), as the audit checklist of Anthropic's eval-audit-and-sweep skill defines it, is output tokens divided by (TTLT − TTFT) for the successful attempt. TTLT is time-to-last-token and TTFT is time-to-first-token, so the interval covers the decode phase only. The checklist warns against dividing by total wall-clock time, which includes prefill, retries and queueing. Doing so conflates throughput with everything else and will systematically penalise whichever arm, or compared configuration, happened to hit more transient errors.